**Q: I supervise field crews. My understanding is that the AGRI connector for Claude can record the day's work, not just look it up. Correct?**

That's correct. The agri-mcp.tcit.cl connector in the Claude marketplace links Claude to AGRI, a cloud farm-management platform, and its listing describes several field-side actions. You can ask Claude to review labor tasks and machinery tasks, and also to create new ones. Claude can confirm daily crew work. It can register harvest tags and irrigation records in AGRI as well. All of these actions run with the permissions of the AGRI user who is connected, and they are scoped to that user's tenant.